`claude-opus-5-6` and `claude-sonnet-5-6` are valid model IDs on Claude Models on Google Cloud (Anthropic managed), spelled just as they are on the Claude API. This platform, which Anthropic operates and developers reach through a Google Cloud project, takes the ID with no prefix in front of it and no `@` date separator. A model ID copied from Claude API code therefore needs no editing.